A logistics company lets its staff query shipment records from claude.ai through an MCP tunnel in Claude Enterprise. Its engineer supplied a certificate authority (CA) and its key at deployment, and has just moved every install onto a new CA. She wants to retire the old one straight away so that nobody forgets it.

One check comes first. Once each install serves the new certificate, she tests the tunnel with a tool call. When that test passes, she asks an Owner (an Owner or Primary Owner of the organization) to open the tunnel's page from **Organization settings > Tunnels** in claude.ai and revoke the old CA under **Certificates**. The Owner identifies it by the old fingerprint that she recorded at the start of the replacement.

Revoking before the test is risky because requests fail immediately on any install that still uses a revoked CA.